A script that has just rendered `image.png` and wants to ask "What's in this image?" has a local file instead of a web address, so it sends the bytes themselves to the Claude API. Using the TypeScript SDK, it encodes the file into a text string and places that string in the user message passed to `client.messages.create`. The source type for this inline delivery is `"base64"`.

```typescript
import fs from "fs";

const imageData = fs.readFileSync("image.png").toString("base64");

// the user message's content:
content: [
  { type: "image", source: { type: "base64", media_type: "image/png", data: imageData } },
  { type: "text", text: "What's in this image?" },
]
```